**I work in litigation support, and my impression is that Claude's Legal plugin is only for people who negotiate commercial deals. True?**

That impression is mistaken. The marketplace listing for the Legal plugin names four groups that it is built for: commercial counsel, product counsel, privacy/compliance teams and litigation support teams. Commercial counsel are one audience among the four, and litigation support is named alongside them. Contract review is part of what the plugin automates, but so are compliance workflows, legal briefings and templated responses, including responses for discovery holds. The listing says licensed attorneys should review all outputs.